**Forum reply, September 2025: "Our ticket-sale bot used to get 529s, and now it gets 429s"**

*Question.* We run a chat bot on Claude Sonnet 4 through the Claude API. It is quiet most of the week, then traffic jumps when concert tickets go on sale. Those jumps once produced 529 errors. Lately we see 429. Were our limits cut?

*Reply.* The announced changes went the other way. Anthropic increased Claude API rate limits for Claude Sonnet 4 on July 17, 2025, and for Claude Opus 4 on July 24, 2025. If your account had usage tier 1–4 rate limits, the higher limits applied immediately, and you did not have to request or enable anything.

The switch in status code fits a different change. On August 11, 2025, Anthropic noted that some customers might encounter 429 (`rate_limit_error`) errors after a sharp increase in API usage, caused by acceleration limits on the API. Comparable situations had previously produced 529 (`overloaded_error`). A ticket launch is that kind of sharp rise, so any alert or handler of yours that watched only for `overloaded_error` should cover `rate_limit_error` as well.

Two later additions help you confirm this:

1. On September 5, 2025, rate limit charts were added to the Console Usage page at `console.anthropic.com/settings/usage`. They show API rate limit usage and caching rates over time, so you can compare them with your sale dates.
2. Since August 19, 2025, error response bodies have included the request ID directly. The `request-id` header that already existed still carries it. If your logs keep only response bodies, errors from after that date contain the ID, while errors from before it had the ID in the header.